# Field guide: ways Claude reaches outside systems, sorted by verb

Start from the verb in your requirement and read off the Claude API tool. Each entry states who executes the call. A *server tool* runs on Anthropic's infrastructure with no handler code from you. An *Anthropic-schema client tool* has a schema that Anthropic publishes, while your application runs every call and returns the `tool_result`.

**"Find out."** A user wants information from beyond the knowledge cutoff, with sources cited. Pick the web search tool (server).

**"Read this."** The webpage or PDF document is already specified, and its full content is needed. Pick the web fetch tool (server).

**"Work through this site."** Claude has to navigate pages, read them, and interact with them, for example on a conference registration site. Pick the browser use tool (client). The browser environment is your own.

**"Operate this desktop."** The task needs screenshots together with mouse and keyboard control, as with a drawing program on a desktop. Pick the computer use tool (client).

**"Connect to that server."** A service is offered through a remote Model Context Protocol (MCP) server. Pick the MCP connector (server), which links the Messages API to it without a separate MCP client.

**"Cope with the catalog."** Your tools number in the thousands. Pick the tool search tool (server), which discovers tools and loads them on demand.

## Telling close neighbors apart

Web fetch and browser use both handle webpages. Fetch retrieves content and costs you no handler, whereas browser use adds interaction and depends on your application to perform each action. Browser use and computer use differ in setting, the first a browser and the second a desktop. Search and fetch differ in whether the page has been specified in advance.